The sales team at a software company says Claude opens with a different model than it did last week, while the finance team sees no difference. The workspace administrator suspects that a fellow admin changed something for one role only.

Anthropic's Compliance API logs administrator changes to model settings, whether for an organization or for a role. In `GET /v1/compliance/activities`, `org_model_default_updated` records a change to the default model setting. `org_model_low_agentic_mode_updated` records efficient mode for unified Chat and Cowork being turned on or off; the type name says "low agentic mode", so a search for "efficient" among type names misses it. `org_model_router_updated` records the model router for unified Chat and Cowork being turned on or off. One request covers all three:

```http
GET /v1/compliance/activities?activity_types[]=org_model_default_updated&activity_types[]=org_model_low_agentic_mode_updated&activity_types[]=org_model_router_updated
```